**Worked example: matching an analyst's tasks to directory entries**

Suppose an operations analyst browses Anthropic's "Powered by Claude" directory, a curated list of businesses that use Claude, looking for products that fit four parts of a project. The matches below rest on what each listing describes.

**Task 1: capture the kickoff call.** Two entries fit. Otter.ai (Communications) provides AI-powered transcription and meeting notes, converting speech to text and generating summaries. Highlight AI (Communications; Data and analytics) is a context-aware desktop assistant. It detects meetings and tasks automatically, transcribes calls, and also helps with writing and research.

**Task 2: work with the data.** Three Data and analytics entries cover different needs. Interop.io supplies an enterprise integration platform for data flow and interoperability between applications and systems. Snowflake spans the end-to-end data lifecycle, from ingesting and processing data through analyzing and modeling it to building and sharing data and AI applications. Julius AI is an AI Data Analyst that lets anyone analyze data and create visualizations, which suits the analyst's need for a chart.

**Task 3: delegate background research.** SuperNinja, made by NinjaTech AI and tagged Business intelligence, is an AI agent for work. It has its own virtual computer and completes workflows ranging from deep research to coding.

**Task 4: publish documentation.** Mintlify (Creative content; Business intelligence) is an AI-native documentation platform. Teams use it to create, maintain and scale documentation sites built for people and for LLMs (large language models).